Tomas was recently made a Claude Tag admin at a manufacturing firm, and his first request is to put the whole company on one starting model for Claude in Slack. He can't find a way to apply it everywhere.

The limit comes from his role. Claude Tag admin settings include a default model, the model that new threads start on, and it can be set at different scopes. A Claude Tag admin like Tomas can set it for a workspace or for a channel. The organization-wide scope belongs to an Owner, who can also set it for a single workspace or channel. Tomas can either ask an Owner to set the company-wide default or configure each workspace himself.